**A session went quiet: who finds out, and who reads it later?**

Someone should hear promptly that an agent session has gone idle, and should look into the reason. The same prompt notice is wanted when a session terminates or hits its budget. In Claude Managed Agents (beta), webhook alerts deliver it. Reading what happened is a separate and optional task: a scheduled process of yours goes through the events of every idle or terminated session, and this process is the offline review job.